# How to Set Up Smart Summary in a Zoom Meeting SDK for Windows App

Smart Summary is a Zoom AI Companion feature that generates meeting summaries with AI, capturing key points, action items and decisions. These steps follow the example in the Zoom plugin of Anthropic's knowledge-work-plugins repository.

**Step 1: Confirm the prerequisites.** AI Companion features need three conditions. The Zoom account settings must have the feature enabled, starting a feature requires host privileges, and the meeting must be in progress, with status `MEETING_STATUS_INMEETING`.

**Step 2: Fetch the helper.** Begin with `IMeetingService`, ask it for the `IMeetingAICompanionController`, and then ask the controller for the Smart Summary helper. The example exits early if either pointer is null.

```cpp
IMeetingAICompanionController* aiCtrl = meetingService->GetMeetingAICompanionController();
if (!aiCtrl) return;

IMeetingAICompanionSmartSummaryHelper* summaryHelper = 
    aiCtrl->GetMeetingAICompanionSmartSummaryHelper();
if (!summaryHelper) return;
```

**Step 3: Write an event handler.** Subclass `IMeetingAICompanionSmartSummaryHelperEvent` and override its callbacks. Four of them report the feature's state: `onSmartSummaryStateNotSupported()`, `onSmartSummaryStateSupportedButDisabled`, `onSmartSummaryStateEnabledButNotStarted` and `onSmartSummaryStateStarted`. The example names its subclass `SmartSummaryEventHandler`.

**Step 4: Register the handler.** Pass its address to the helper's `SetEvent` method.

```cpp
SmartSummaryEventHandler summaryHandler;
summaryHelper->SetEvent(&summaryHandler);
```

**Step 5: Handle the unsupported case.** When `onSmartSummaryStateNotSupported()` is called, the meeting doesn't support smart summary. One possible cause is that the account does not have the feature enabled, which is the first prerequisite in Step 1.